# The `/comps` command in Claude for Financial Services

Anthropic's GitHub repository anthropics/financial-services ships a slash command, `/comps`, as part of its financial-analysis vertical plugin. The definition lives in `plugins/vertical-plugins/financial-analysis/commands/comps.md`, and its stated goal is an institutional-grade comparable company analysis ("comps") with operating metrics, valuation multiples and statistical benchmarking. The file's front matter shows what the command expects as its argument:

```
---
description: Build a comparable company analysis with trading multiples
argument-hint: "[company name or ticker]"
---
```

The work proceeds in four steps. Claude first gathers company information, using the name or ticker if one was supplied and otherwise asking, "What company would you like to analyze?" It then loads the skill that builds the analysis, referenced as `skill: "comps-analysis"`. The third step creates the Excel output, and the fourth delivers it.

Before anything is built, the command has Claude establish why the analysis is wanted. Three questions serve this purpose. "What's the key question?" separates valuation, efficiency and growth comparison. "Who is the audience?" distinguishes an IC (investment committee), a board and a reader who wants a quick reference. "Do you have a preferred format or template?" lets the user state a layout preference.

Delivery has two parts. One is the comps analysis itself as an Excel (.xlsx) file. The other is a summary that explains the rationale for the peer group, gives key insights on which companies trade at a premium or a discount, and lists the median multiples for reference. The repository describes such output as draft analyst work product for review by a qualified professional, not as investment advice.